**Q: Does offering ZDR to customers add work to a Claude API user profiles setup, and does it have to wait until the end?**

It adds a step if you offer zero data retention (ZDR) to your end customers in promptable offerings on certain models. End customers are the customers using Claude through your product or platform. First accept terms that cover their traffic. Then check which end customers are eligible and split your traffic into workspaces. There's no need to wait: this step can start before you finish creating profiles, sending their IDs, and confirming that requests carry them. If Anthropic told you that your end customers apply to Anthropic for ZDR, you don't check them yourself. On a cloud platform, ask your account team first whether you can offer ZDR.